An engineer with a collection of example documents may wonder whether Claude can be trained on them through the Claude API. For now it cannot, and the way to explore the idea is to raise it with one's contact at Anthropic. The engineer is also not starting from a bare language model, because Claude has already had further training that made it a helpful assistant. Training a pretrained model on additional data like this is called fine-tuning, which the Claude API does not currently offer.